**The `speed` parameter (Claude API, count_tokens)**

`speed` sets the inference speed mode for a request to `POST /v1/messages/count_tokens`, the Claude API's token-counting endpoint. The parameter is optional and accepts `"standard"`, `"fast"`, or null. Choosing `"fast"` enables high output-tokens-per-second inference. One condition applies: some models require the `fast-mode-2026-02-01` beta header when the value is `"fast"`. In the request body, the field is written as:

```json
"speed": "fast"
```